**We already have a requirements doc, some design notes and a codebase with tests. Am I right that SpecSheriff can take in what we have instead of making us start from a blank spec?**

Yes, and the skill for that job is `spec-adopt`. SpecSheriff is a Claude marketplace plugin for spec-anchored development, and its `spec-adopt` skill turns a project's existing documents, such as a specification, requirements or design notes, into nodes of the SpecSheriff specification. It handles your code and tests as well: `spec-adopt` binds the existing code and tests to the specification's rules with SpecTags. Your requirements doc and design notes would become nodes, and SpecTags would connect your current code and tests to the rules.